Writing similar logic a second time in an MCP server is the signal to move it into a function instead of copying it from one tool into another. Common operations that should be shared include pagination, filtering, field selection and formatting, while authentication and authorization logic should sit in one central place. These rules come from the Node/TypeScript guide in Anthropic's mcp-builder skill, which addresses existing projects on `@modelcontextprotocol/sdk` v1 and files them under "Avoid Duplication."